Thorough answers and low token usage pull in different directions, and the Claude API lets a developer choose the balance. Claude Opus 4.5 received this control as a beta on November 24, 2025. Claude Opus 4.6 gained it on February 5, 2026, the same date on which the beta header requirement ended. The control that trades thoroughness against efficiency is the effort parameter.